Version 1.24 is the minimum for the `mcp` Python package in the Claude Managed Agents (beta) pattern that wraps a Model Context Protocol (MCP) server as custom tools, which are tools your own code runs. The reason is a rename. Before that version the HTTP client was called `streamablehttp_client`, and the Python code for this pattern uses the newer spelling, `streamable_http_client`, from the module `mcp.client.streamable_http`.

```bash
pip install "anthropic[mcp]" "mcp>=1.24"
```

```python
from mcp.client.streamable_http import streamable_http_client
```